# Timeline: One Zoom Windows SDK Response, From Server to Callback

According to the Windows message loop guide in the partner-built Zoom plugin for Claude, the Zoom Windows SDK handles asynchronous operations with COM/Windows messaging. A response passes through four stages before application code sees it.

1. **Arrival.** An SDK thread receives the response from Zoom servers.
2. **Posting.** A Windows message is posted to the application's message queue.
3. **Processing.** The application must pick the message up, using either `GetMessage()` or `PeekMessage()`.
4. **Dispatch.** The message is dispatched, and only then is the callback function invoked.

Stage three is the application's duty. In a program without a message loop, the sequence stops after stage two and the message stays in the queue.

From the outside, the stall is quiet. The guide reports that the SDK gives no error messages, that callbacks never fire, and that debug output shows "waiting..." with nothing happening afterward. What the developer eventually sees is a timeout, after 10 to 30 seconds.

To learn whether stage four is ever reached, the guide suggests a quick test: put a log line in the authentication callback.

```cpp
void onAuthenticationReturn(AuthResult ret) {
    std::cout << "CALLBACK FIRED!" << std::endl;  // Does this ever print?
}
```

A run in which that text never prints means, by the guide's reading, that the application is not processing Windows messages.